A podcast producer records interviews over Zoom and wants the routine chores around each session to run on their own. Her developer already receives Zoom's real-time event notifications, called webhooks, and asks which chore belongs to which event.

The webhook handler example in the partner-built Zoom plugin (anthropics/knowledge-work-plugins) suggests follow-up actions in its comments. On `meeting.started`, it suggests triggering recording or sending notifications. On `meeting.ended`, it suggests processing analytics or downloading recordings. On `recording.completed`, which fires when a cloud recording finishes processing, it suggests downloading the recording:

```javascript
case 'recording.completed':
  console.log(`Recording ready: ${payload.object.topic}`);
  // Download recording (see recording-pipeline.md)
  break;
```

The handler itself only logs the meeting topic in these cases, so the developer writes the actions. The download is covered in the plugin's `recording-pipeline.md`.